**Reading Claude Code settings from a mod**

*Do I have to open each settings file and merge them myself to learn what's in effect? And can I check just the managed ones?*

No merging needed. `$.settings.read()`, in the mods API that hooks receive as `$`, resolves to a single object with the settings of every source in use, merged by precedence. Its top-level keys match a `settings.json` file, for instance `permissions` and `hooks`. To see one source alone, pass `{ source }`; `policy` is the name for managed settings.

```javascript
const merged = await $.settings.read()
const managed = await $.settings.read({ source: 'policy' })
```

A source that holds no settings comes back as `{}`.